**Thirty tools in one Claude Opus 5.5 request: do I have to delete ten of them?**

*Somebody told me the Claude API tops out at 20 tools, and my assistant exposes 30.*

The number 20 is real, but it counts something narrower. On Claude Opus 5.5, as on Claude Mythos Preview and every model versioned 5.5 or lower, structured outputs allows a maximum of 20 tools with `strict: true` in a single request. Tools that aren't strict are left out of that count. Your 30 tools satisfy this particular limit as long as 20 or fewer carry `strict: true`. Check the strict ones against the other per-request limits too: 24 optional parameters and 16 union-type parameters, each totaled across strict schemas, plus additional internal limits.